**I have the replacement connect token for our Claude Enterprise MCP tunnel. How do I load it into a Secret, and what do I call the Secret?** *Helm install, and we store the token ourselves.*

Read the token at a silent prompt and pipe it to `kubectl`, which names the Secret with a timestamp:

```bash
(
  printf 'Connect token: '; read -rs TOKEN; echo
  [ -n "$TOKEN" ] && printf %s "$TOKEN" |
    kubectl -n mcp-tunnel create secret generic "tunnel-connect-$(date +%Y%m%d%H%M)" \
      --from-file=connect-token=/dev/stdin
)
```

`read -rs TOKEN` takes the value without echoing it, and the token is stored under the key `connect-token`. When the command succeeds, `kubectl` prints the new Secret's name, which you then set as `tunnel.connectTokenSecret`. If your install uses a name other than `mcp-tunnel`, put that name in the command instead.